"I want a bot for our board meetings," says the IT volunteer at a small housing charity. He hasn't decided whether it should take down every word, write a short recap, or create follow-up tasks. He only knows that the meetings happen on Zoom.

The `/build-zoom-bot` skill in the partner-built Zoom plugin for Claude, found in Anthropic's `anthropics/knowledge-work-plugins` repository, begins with this gap. The first step of its workflow tells Claude: "Clarify whether the bot needs to join, observe, transcribe, summarize, or act." That step comes before the skill routes to any Zoom technology.

For the volunteer, the three ideas map onto three of those verbs. Taking down every word is transcribing, a recap is summarizing, and creating tasks is acting. When he runs `/build-zoom-bot`, he should be ready to say which of the five jobs his bot has.